Claude Code needs no custom integration code to operate on Claude API resources, provided the `ant` CLI is installed and authenticated. It runs `ant` commands, parses their structured output and uses the results to complete the request. Examples of what it can be asked include uploading every PDF in `./reports` to the Files API and printing the resulting IDs, summarizing which recent agent sessions errored, and pulling a session's events to find where the agent got stuck.